The single-credential rule in Anthropic's SDKs arrives with the releases that use Claude API version `2026-10-21`. A client keeps either an API key or some other credential, such as an authentication token, but never several at once. The cause is a header change: the key has joined the token in `Authorization`. If the program passes no credential in code, the client goes through the credential precedence order, a ranked list of places to look, and takes its one credential from there.